**What users can do with the Grasshopper Bank connector**

The Grasshopper Bank connector, an MCP server that links Claude to a customer's banking data, supports four activities named in its Claude marketplace listing. Users can query balances, analyze spending patterns, retrieve transaction history and surface financial trends. All four are done through natural language, meaning that the customer asks Claude in ordinary words.